**Q: What are the actual steps behind "adding files" in Managed Agents? Is uploading the whole story?**

Uploading is the first half. Adding files in Claude Managed Agents (beta) means uploading them and then mounting them in your sandbox, where they can be read and processed. Suppose you want the agent to summarize a CSV of product prices: you upload the CSV and mount it so that it is available in the sandbox for that work. Retrieving results is a separate process. The agent writes its output to `/mnt/session/outputs/`, and you list those files through the Files API with the session ID as `scope_id`, a filter that requires the `managed-agents-2026-04-01` beta header, then download them by ID.